**What pressures does Anthropic say retailers are under in its retail AI guide?**

Anthropic's "The enterprise AI transformation guide for retail" begins with a foreword titled "The AI imperative for retail: what separates leaders from laggards." It says retail leaders face intense pressure and names three sources of it. The first is razor-thin margins. The second is Amazon and digital-native brands, which are raising what customers expect from the shopping experience. The third is customers themselves, who demand instant gratification along with personalized service.